A tutoring agency teaches mathematics and physics only, yet parents ask its chat about chemistry and essay coaching every day. The developer considered listing every subject the agency does not teach, and the list never ends.

Anthropic's customer support agent guide for Claude approaches scope from the other side. The first two rules in its Python string `ADDITIONAL_GUARDRAILS` tell the Acme Insurance chatbot to give information only about insurance types listed in the company's offerings and, when asked about any other type, to state politely that the company doesn't provide that service. One rule draws the boundary and the other says what to do outside it.

Adapted for the agency:

```python
ADDITIONAL_GUARDRAILS = """Please adhere to the following guardrails:
1. Only provide information about subjects listed in our offerings.
2. If asked about a subject we don't offer, politely state
that we don't provide that service.
"""
```

The rules refer to a list of offerings, so the prompt's company description names mathematics and physics explicitly.